The `ant` CLI does not pass `ANTHROPIC_WORKSPACE_ID` into a Workload Identity Federation token exchange when no profile is in use. A profile is a named configuration file read by both `ant` and the Anthropic SDK. To select a workspace with the CLI, add `workspace_id` to a federation profile and point `ANTHROPIC_PROFILE` at the profile's name. For a profile stored as `configs/production.json` in the configuration directory, the relevant field and variable are:

```json
"workspace_id": "wrkspc_..."
```

```bash
export ANTHROPIC_PROFILE="production"
```